Diego built a terminal helper for the staff of a bike shop. It prints every message that comes back, so the mechanics see whole Python objects on screen when they only want to read Claude's words.

The fix in the Python Agent SDK is to filter by type while reading a `ClaudeSDKClient` response. Diego imports `AssistantMessage` and `TextBlock` from `claude_agent_sdk`. In the `receive_response()` loop he keeps only messages that are `AssistantMessage` instances, walks through the blocks in `message.content`, and prints `block.text` for each block that is a `TextBlock`:

```python
import asyncio
from claude_agent_sdk import ClaudeSDKClient, AssistantMessage, TextBlock


async def main():
    async with ClaudeSDKClient() as client:
        await client.query("How do I true a bicycle wheel?")
        async for message in client.receive_response():
            if isinstance(message, AssistantMessage):
                for block in message.content:
                    if isinstance(block, TextBlock):
                        print(f"Claude: {block.text}")


asyncio.run(main())
```

Other message types, including the closing `ResultMessage`, pass through the loop unprinted.